**Q: I just moved over to our privacy team and I'm still learning the acronyms. What would Claude's privacy plugin actually help me with?**

Anthropic gives the Privacy Legal plugin for Claude four jobs. First, it reviews data processing agreements (DPAs) against your playbook. Second, it triages privacy impact assessments (PIAs) and data protection impact assessments (DPIAs). Third, it drafts responses to data subject access requests (DSARs) with the right statutory timeline. The fourth job is monitoring: Privacy Legal watches for drift between what your organization's policy promises and what its practice does.